**Q: I learned that Claude Code always has to read a file before overwriting it. Is that true for every model?**

No. Claude Opus 4.6, Claude Haiku 4.5, and older models always require the read. Other models can use the Write tool to overwrite an unread file when two conditions hold: reading the file wouldn't need a permission prompt, and the Read tool is available. For a file outside your working directories, Claude might still need to read it first.

Some files need the read no matter which model you run. Jupyter notebooks are one example. Another is a file that Claude has read only partially, which comes with a `PARTIAL view` notice.